Audit and measurement are separate tools in an eval-driven effort to lower a Claude app's cost, and each answers its own question. The prompt audit identifies what is wrong with a prompt, such as dated instructions. Cost measurement shows how much that wrongness costs. An audit finding therefore carries no price: a badly written prompt is not evidence that the prompt is the source of the spend, and a developer should not assume that the prompt is where the cost lives until runs have been measured.